**Exception for one Claude Enterprise user, then roll it back later. Which calls?**

Two Spend Limits API endpoints handle this. `POST /v1/organizations/spend_limits` creates a per-user override, which pins the member to a specific limit regardless of what their group, seat tier or organization default would give them. `DELETE /v1/organizations/spend_limits/{spend_limit_id}` removes the override. Your Enterprise Admin API key needs the `write:spend_limits` scope for both.

Check what the rollback lands on before you run it. After the delete, the member goes back to the limit they inherit. When there is no inherited limit to return to, the member is left unlimited, so removing an override can take away their cap entirely.